A sales manager read a blog post praising an add-on that links a customer-tracking app to an AI agent. He has the install page open, but he doesn't know whether it is the right choice among the alternatives.

The KitScout plugin on the Claude Marketplace includes a skill for this situation, `find-agent-tools`. Its description names three occasions for use. The first is when a user asks which tool, MCP server, Agent Skill or Claude Code plugin to use for a product or task. The second is when the user wants to connect an app to their agent. The third is when the user is about to install a tool found on the web.

The manager's case meets the second and third occasions, and asking which tool to pick would meet the first. KitScout's listing says the plugin finds and verifies the right MCP server, skill or plugin for each step.